Dan runs support for a bicycle retailer and is writing tests for a Claude assistant. Some questions have one right reply, such as the number of gears on a model. Others, like advice on choosing a saddle, can be answered well in many wordings. He wonders what to record as "correct" for the second kind.

In the Claude Cookbook recipe "Building evals" (March 3, 2024), the reference that a model's output is compared to is called the golden answer, and it can take two forms. It can be a mandatory exact match, which suits the gear count. It can also be an example of a perfect answer, meant to give a grader a point of comparison to base their scoring on. For the saddle question, Dan writes one ideal reply, and the grader scores Claude's output by comparing it with that reply.